The `request-id` header is a response header on Claude Models on Google Cloud (Anthropic managed), which is the Claude API operated by Anthropic and reached through a Google Cloud project. It holds the request ID. Successful responses from this offering carry the `request-id` header.